**Sample maintenance notice for teams that build on the deployment**

An operator of self-hosted Claude Managed Agents could send client teams a notice like this one before redeploying 0.16.x in place of 0.20.0.

*Subject: outage for a rollback from 0.20.0 to 0.16.x*

We are returning to the release that we ran before the upgrade. The service will be down during the swap. We will ask you to stop your clients, give running sessions a chance to finish, and then stop the workers that we started ourselves.

Please do the following while 0.20.0 is still up:

1. **Download Files API outputs.** The older release can't serve them. Stop giving your agents work, let sessions finish, and download the outputs that you need. After that, remove the `self-hosted-files-2026-12-09` beta from your clients, because the older release can refuse it.
2. **Finish long Claude Haiku 4.5 work.** Releases 0.16.x and earlier permanently end a Claude Haiku 4.5 session at its next turn if its history exceeds 200,000 tokens. Complete any task that you need from such a session now.
3. **Tell us which session files to copy.** Sessions can lose files when 0.16.x or earlier starts. Recovery is possible only on Docker Compose, so a Kubernetes deployment depends on copies made before the swap. We will make those copies once clients and workers are stopped.

Your scheduled deployments need no changes from you. They will not run on the older release, and they won't run until we upgrade again, so plan for any recurring work that relies on them.